Use cases for Claude Cowork should come from the people doing the work rather than being prescribed from above, Anthropic advises for the first month of a rollout. The people to ask are employees already trying the tool in their daily jobs, most of whom have been using AI for chat. They become the first pilot leads and identify what matters to their function. Anthropic's guide "Deploying Claude across your organization" calls them power users.